**Which Ruby SDK version covers Foundry and AWS middleware**

Supplying middleware to the AWS client or the Bedrock Mantle client in Ruby became possible on 2026-11-09, when version 2.7.0 of the Anthropic Ruby SDK let both clients take a `middleware:` argument. Working with Microsoft Foundry through a client made for that platform became possible slightly earlier, on 2026-11-04, when the SDK's 2.5.0 release added its Microsoft Foundry client.